To let a Claude Managed Agents (beta) session reach Linear's MCP server with an API key that stays the same, store the key in the user's vault next to the server's URL. There is no refresh flow to configure. The Python SDK call looks like this:

```python
client.beta.vaults.credentials.create(
    vault_id=vault.id,
    display_name="Linear API key",
    auth={
        "type": "static_bearer",
        "mcp_server_url": "https://mcp.linear.app/mcp",
        "token": "lin_api_your_linear_key",
    },
)
```

Personal access tokens and similar fixed tokens are handled the same way, through the credential type `static_bearer`.